Appointment data for a chain of hair salons sits behind an MCP server, and a developer wants a rebooking agent to use it without an access token pasted into prompts. The agent runs on a self-hosted Claude Managed Agents server.

Two features fit: the MCP connector connects the agent to the MCP server, and a vault stores the token. A self-hosted server adds a requirement of its own. The MCP server's host has to be on the allowlist for MCP servers.

The salon system issues OAuth credentials, which brings a second entry: the host of the token endpoint must be added too. If the MCP server is at `mcp.salon.example` and the token endpoint is at `auth.salon.example`, both hosts are needed. With credentials that don't use OAuth, the MCP server's host is the entry to add.